A publisher of tabletop role-playing adventures wants a complete campaign book, around 250k tokens, drafted in one response, and is willing to wait for it. The developer needs to know which Claude model can write that much.

The Message Batches API can, with the beta header `output-300k-2026-03-24`, which supports up to 300k output tokens. It applies to these models:

- Claude Opus 4.6, Opus 4.7, Opus 4.8, Opus 5 and Opus 5.5
- Claude Sonnet 4.6, Sonnet 5 and Sonnet 5.5
- Claude Haiku 5.5

Both conditions matter: the request goes through the Message Batches API and carries the header. On the synchronous Messages API, Claude Haiku 5.5 is limited to 128K output tokens. Being newer does not put a model on the list, since Claude Opus 5.6, Claude Sonnet 5.6 and Claude Fable 5.2 are not named, and neither is Claude Haiku 4.5.